Customers and agents in a Zoom Cobrowse SDK session each need a JWT, and those tokens are generated on a server. The zoom-cobrowse-sdk skill's quick start configures that server through three `.env` values:

```bash
ZOOM_SDK_KEY=your_sdk_key_here
ZOOM_SDK_SECRET=your_sdk_secret_here
PORT=4000
```

Dependencies go in beforehand with `npm install`, and once the file exists `npm start` launches the service. The code being run is Zoom's official auth endpoint sample, obtained with `git clone https://github.com/zoom/cobrowsesdk-auth-endpoint-sample.git`.